A financial crimes agent, short on time, writes a two-line email to Anthropic: her agency's name and "please send records for this Claude account." A colleague points out that nobody reading it could tell what the case concerns.

Anthropic asks that a law enforcement request for records include two items about the case itself: a description of the legal inquiry and the matter type of the legal inquiry. They are separate entries, so the agent writes a description of what she is investigating and then states what type of matter it is. She qualifies to send the request because she is authorized to gather evidence in connection with an official investigation. Any disclosure of account records by Anthropic PBC happens solely in accordance with its Terms of Service and applicable law.